Diego counts how many messages each person sends in remote Claude sessions by tallying entries with the role `user`. One quiet colleague seems to have sent dozens, some quoting other people's messages.

Many of those entries are probably tool results. For some products, the Compliance API endpoint for retrieving remote session messages returns a session as the user's chat messages, and it can include the assistant's tool calls whether or not the user saw them. A call is an `assistant` entry with `tool_use` blocks. Its result is a `user` entry with `tool_result` blocks and `sent_by_user_id` null, so Diego can exclude entries of that shape.

Two cautions apply. Results can include sensitive data and other people's messages. And a call's arguments are those the assistant asked for, before any change by the user.